Some constraints in a prompt cannot be allowed to slip. For a rule that Claude absolutely must follow, the recommended approach is to say it twice: once near the top and once again close to the end of the context. The first statement belongs early in the system prompt. Repeating it this way works with the tendency of large language models to weight the beginning and end of a long context more heavily than the material between them.